**Timeline: from Claude Dashboards to Claude Data**

**October: the beta.** Anthropic launched Claude Dashboards in beta. It enabled teams to ask quick questions of their company's data in tools like Amazon Redshift, BigQuery, and ClickHouse.

**November 10, 2026: general availability and a new name.** Claude Dashboards became generally available as Claude Data. Anthropic's explanation for the rename was that the way companies use their data is broader than dashboards. The same announcement launched Claude Whiteboards and Claude Sheets in beta, and all three products are offered on all paid plans.

Two of the changes described that day concern loading and history:

- *Caching.* Previously, every dashboard reloaded on every load. Dashboards now support caching for faster loading, and a refresh cadence can be set for each dashboard individually.
- *Tracked changes.* Users can see who has made edits and roll back to a specific version if needed.

Anthropic also named partners for Claude Data, which include Amplitude, Mixpanel, Omni, PostHog, Sigma, and ThoughtSpot.

On Team plans, Claude Data is on by default, as are Whiteboards and Sheets.

**November 20, 2026: the scheduled Enterprise default.** Anthropic set this as the date for Claude Data to turn on by default on Enterprise plans. That treatment differs from Whiteboards and Sheets, which are off by default for Enterprise. Admins are not bound by any of these defaults and can change them anytime in Organization settings > Artifacts.